**Which schema edits trigger a recompile on Claude Opus 4.8, and which are safe?**

For structured outputs on Claude Opus 4.8, Claude Mythos Preview and other models at version 5.5 or lower, the Claude API caches the grammar that it compiles from your JSON schema. Structural edits invalidate that cache. Edits confined to `description` fields don't. Take this schema:

```json
{
  "type": "object",
  "properties": {
    "name": { "type": "string", "description": "Customer name" },
    "email": { "type": "string" }
  },
  "required": ["name", "email"],
  "additionalProperties": false
}
```

Changing "Customer name" to "Full name of the customer" keeps the cached grammar. Adding an `age` property changes the structure, so the next request has extra latency while the new grammar compiles. If the request also uses tools, changing its set of tools invalidates the cache as well.